**I want to log what each agent handed back to the workflow in a Claude Managed Agents run. Which event carries those return values?**

None does. With dynamic workflows (beta), the session's agent writes a workflow, a program that runs other agents in threads and combines their results. Three things stay out of a client's view:

- the result each thread returns to the workflow
- the tool calls the agent makes to start and manage runs
- the workflow's code

Only the code has a workaround: you can ask the agent for the workflow. For logging, you still have the `workflow_run` events on the session's event stream, such as `workflow_run.phase_started`, `workflow_run.phase_ended` and `workflow_run.status_ended`, along with the events of the run's threads.